# What a Bash Sandboxing Policy Leaves Uncovered in Claude Code

Bash sandboxing in Claude Code has the operating system restrict where Claude's shell commands can write and which websites and servers they can contact. An organization can require it on its computers through managed settings, the configuration that administrators deliver by MDM, a `managed-settings.json` file, or server-managed settings. The resulting policy sets limits on files, hosts, and credentials.

Those limits do not reach everything that Claude Code does. Several tools and programs operate outside them, and each one is governed by a control of its own. Bash sandboxing is not a security boundary, and an administrator has to plan for these parts separately.

**File and web tools.** When Claude works through its file tools or web tools instead of a shell command, the policy's file, host, and credential limits do not apply. Permission rules are the control here, and a `Read` deny rule is one example.

**Command hooks.** A command hook is a hook that runs a command, and it executes outside the policy's limits. The key that administrators look to for hooks is `allowManagedHooksOnly`.

**Local MCP servers.** A local Model Context Protocol (MCP) server is a program that Claude Code uses for additional tools. It too sits outside the limits on files, hosts, and credentials, and its control is managed MCP.

**Other processes.** These three categories are not the full list, since other processes also run unsandboxed and need their own review.

Suppose an administrator has deployed a policy with a managed list of allowed hosts. That list constrains Claude's sandboxed shell commands. It does not constrain a local MCP server or a command hook on the same computer, so the administrator turns to managed MCP for the first and `allowManagedHooksOnly` for the second.